**Q: How far back does LSEG's `/analyze-bond-basis` look for basis history, and with what settings?**

A: To track the historical basis, the LSEG Financial Analytics Plugin's `/analyze-bond-basis` command tells Claude to call `tscc_historical_pricing_summaries` with a tenor of 3M and an interval of P1D:

```
tenor: "3M"
interval: "P1D"
```

The call is made for both instruments, the bond future and the cheapest-to-deliver (CTD) bond. With the two price histories, Claude assesses three things: the basis trend, its volatility and its historical range. This is the fifth step of the seven-step workflow, and historical context is one of the parts of the final report.